`evaluatedPermission()` on a tool-use event tells an Anthropic Java SDK client whether a Claude Managed Agents tool call is paused for a decision. Its result is compared, using `equals`, against an `Optional` holding `BetaManagedAgentsAgentEvaluatedPermission.ASK`. That enum belongs to the beta package `com.anthropic.models.beta.sessions.events`. A match means the session is waiting for an allow or deny confirmation.

```java
import com.anthropic.models.beta.sessions.events.BetaManagedAgentsAgentEvaluatedPermission;
import java.util.Optional;

var ask = Optional.of(BetaManagedAgentsAgentEvaluatedPermission.ASK);
var call = event.asAgentToolUse();
boolean paused = call.evaluatedPermission().equals(ask);
```